Jackie Vullinghs, Partner at the venture capital firm Airtree, told Anthropic what the firm found about integrations: "Claude Cowork's value scales with the number of systems you connect it to." She spoke after Airtree had connected Cowork to most of the tools its team uses day to day, among them Notion, Slack, Google Drive and Gmail.